Anthropic's article "Optimize code performance quickly," published October 6, 2025, recommends using traditional profilers and AI tools together for best results. Each has its own job. Profilers like Chrome DevTools or Datadog show where an application spends time and help identify hot spots in production environments. AI tools like Claude explain why specific code is slow and suggest concrete optimizations.